`CMA_SANDBOX_MAX_IDLE`, placed in the `.env` file of a Docker Compose deployment of self-hosted Claude Managed Agents, determines how long a sandbox stays running after a turn ends. Its default is 1 minute. The variable concerns the sandbox, the environment where the agent works; how long an idle session keeps its `/workspace` volume is set separately by `CMA_SANDBOX_WORKSPACE_KEEP`.